`redacted_thinking` and an empty `thinking` block shouldn't be confused in the Claude API, even though neither offers words to read. A `redacted_thinking` block results from reasoning being redacted for safety and holds encrypted data. An empty `thinking` block, such as one returned with `display: "omitted"`, is an ordinary thinking block whose text is the empty string. Text that a developer writes into an empty block before resending it is ignored by the API.